A delivery manager setting up an AI-assisted migration team needs to decide how many people to assign and how work should pass from step to step. LG CNS's Build Center offers a working pattern built around Claude Code. A typical project runs in pods of five to seven people: a Solution Owner, Architect, Engineers and DevOps. Work starts with planning, in which the team presents the project objective and intent to Claude and asks it to propose an approach. Once the direction is set, the work is decomposed into small, clearly scoped tasks defined in YAML. Context is then chained through the local file system, which means each stage's output is stored as files and passed to the next stage.